**What does the launch-watcher agent in Anthropic's claude-for-legal repo actually do?**

It watches your launch tracker, either Jira or Linear, for upcoming launches that likely need legal review and flags them early. The agent is defined in `product-legal/agents/launch-watcher.md` in the claude-for-legal GitHub repository and belongs to the Product Counsel Plugin. Its stated purpose is to solve a specific problem: product counsel gets blindsided when a launch shows up two days before ship date with no legal review. The agent surfaces what is coming, filtered down to the items that actually need a lawyer's look.